# Which request lists a telemetry destination's workspaces on your platform?

The beta List Telemetry Destination Workspaces endpoint returns the workspaces on a telemetry destination's workspace list. Every version of the call ends in `/organizations/telemetry_destinations/$DESTINATION_ID/workspaces`, while the host and the credentials depend on where you reach Claude.

**If you call the Claude API directly**, use `api.anthropic.com` and pass your API key as a bearer token:

```bash
curl https://api.anthropic.com/v1/organizations/telemetry_destinations/$DESTINATION_ID/workspaces \
    -H 'anthropic-version: 2026-10-21' \
    -H "Authorization: Bearer $ANTHROPIC_API_KEY"
```

**If you use Claude Platform on AWS**, the host includes your region, and curl signs the request with AWS SigV4 using your access key and secret key. The request also carries a session token and a workspace ID as headers:

```bash
curl https://aws-external-anthropic.$AWS_REGION.api.aws/v1/organizations/telemetry_destinations/$DESTINATION_ID/workspaces \
    -H 'anthropic-version: 2026-10-21' \
    --aws-sigv4 "aws:amz:$AWS_REGION:aws-external-anthropic" \
    --user "$AWS_ACCESS_KEY_ID:$AWS_SECRET_ACCESS_KEY" \
    -H "x-amz-security-token: $AWS_SESSION_TOKEN" \
    -H "anthropic-workspace-id: $ANTHROPIC_AWS_WORKSPACE_ID"
```

**If you use Google Cloud (Anthropic managed)**, the host is `claude.googleapis.com`, the path begins with your Google Cloud project, and the bearer token comes from gcloud application-default credentials:

```bash
curl https://claude.googleapis.com/v1/projects/$ANTHROPIC_GOOGLE_CLOUD_PROJECT/locations/global/claudeOrganization/invoke/v1/organizations/telemetry_destinations/$DESTINATION_ID/workspaces \
    -H 'anthropic-version: 2026-10-21' \
    -H "Authorization: Bearer $(gcloud auth application-default print-access-token)"
```

All three requests send `anthropic-version: 2026-10-21`. That header takes a string and is optional for this endpoint. A second optional header, `anthropic-beta`, takes an array of AnthropicBeta values, and none of the three requests above includes it.